How much evidence a Claude API cost decision needs depends on what is being decided. For one cost-cutting change, a small eval owned by the project is acceptable, but only with repeated trials: keep running them within the approved budget until the difference stands clear of run-to-run noise, and never act on a single case moving. Switching production to the optimized configuration demands more. That step is held to the published bar, which is about fifty cases and no fewer than five trials for every configuration.